**Four plausible beliefs that mislead a Claude cost search**

Each belief below comes up when teams use an eval to find a cheaper pairing of Claude model and effort level.

**"More effort can only help the score."** Effort curves belong to a model family and are not always monotonic. One measured family scored better at medium than at high. Another measured score curve had a knee, a bend between the extremes that a test of only the endpoint effort levels cannot reveal.

**"The lower tier is the cheaper one."** Per-run cost does not dependably follow tier order, and a model one tier up can come in below the tier beneath it. For that reason a team trimming a tuned app on a current-generation model does more than lower effort step by step from where it stands. It always adds a single probe of the next tier up at low effort.

**"The harness total is what we will be billed."** The Claude API bills cached tokens using exact token counts from the cache breakpoints. A harness ledger may treat cache reads and writes another way, enough to change the reported cost of the same run materially. Find out how the ledger prices those two items before quoting any absolute cost.

**"Noise can be estimated once results are in."** The noise bar is measured before the search starts, because the margin over the quality floor and the rule for promoting a new leader both depend on it. Repeat runs of the incumbent configuration supply it, and so does pass@k over existing results files. The size can be large: one recorded small-set example swung about 8 points, ±6 across repeats, from sampling alone.